**`CLAUDE_CODE_ENHANCED_TELEMETRY_BETA`**

`CLAUDE_CODE_ENHANCED_TELEMETRY_BETA=1` is required on each Claude Code client before traces work through the Claude apps gateway, in addition to a `telemetry.forward_to` destination that enables `traces`. It is not among the variables the gateway pushes, so an administrator sets it in the `env` block of a managed policy:

```yaml
env:
  CLAUDE_CODE_ENHANCED_TELEMETRY_BETA: "1"
```

Developers approve the variable in the same security approval dialog that the pushed telemetry endpoint already triggers.